The continuous-integration run for a flashcard app turned red this morning at the type-checking step, right after the Claude library's middle version number went up. Every unit test still passes, and the app generates cards exactly as before.

That pattern matches a stated exception in the versioning policy of the Anthropic Python SDK. The `anthropic` package generally follows SemVer (semantic versioning), but a change that affects only static types, the annotations a type checker reads, and doesn't break runtime behavior may be released in a minor version even though it is backward-incompatible. The developer's calls to the Claude API keep working; what needs attention is the app's own annotations or checker complaints. To note which release introduced the change, the developer can print the version in use:

```python
import anthropic

print(anthropic.__version__)
```